Developer API keys and Admin API keys are the two kinds of API key on Claude Platform, each named for its main job. Both are secrets that you create and send with each request. A Developer API key works with the APIs that call Claude, such as Messages, Files, and Managed Agents. An Admin API key works with the APIs that manage and report on an organization, such as the Admin API and the Compliance API.